**How to locate CLAUDE.md files the way claude-md-improver does**

Discovery is the first phase of claude-md-improver, a skill in the CLAUDE.md Management plugin of the anthropics/claude-plugins-official repository that audits the CLAUDE.md context files used by Claude Code. These steps follow its approach.

**Step 1: Run the search.** The skill uses this command to find the files in a repository:

```bash
find . -name "CLAUDE.md" -o -name ".claude.md" -o -name ".claude.local.md" 2>/dev/null | head -50
```

The command matches three file names, discards error output and keeps the first 50 results.

**Step 2: Identify each file's type.** The skill recognizes five kinds of file, each with its own location and purpose.

| Type | Location | Purpose |
|---|---|---|
| Project root | `./CLAUDE.md` | Primary project context, checked into git and shared with the team |
| Local overrides | `./.claude.local.md` | Personal or local settings, gitignored and not shared |
| Global defaults | `~/.claude/CLAUDE.md` | User-wide defaults across all projects |
| Package-specific | `./packages/*/CLAUDE.md` | Module-level context in monorepos |
| Subdirectory | Any nested location | Context for one feature or domain |

**Step 3: Account for nesting in a monorepo.** A repository may hold a root `./CLAUDE.md` alongside a file such as `./packages/api/CLAUDE.md`, which the skill classes as package-specific. According to the skill, Claude auto-discovers CLAUDE.md files in parent directories, and this makes monorepo setups work automatically.

Once the files are found, the skill moves to Quality Assessment, where each one is evaluated against the quality criteria.